Sam builds a trivia app in Go. An earlier revision of a saved Bedrock agent note contains the answers to next week's quiz, pasted in by mistake, and he goes looking for a call that acts on that one revision. He finds no delete method for revisions.

The Anthropic Go SDK handles versions of memories (entries in a Bedrock memory store) through the beta service `client.Beta.Bedrock.MemoryStores.MemoryVersions`. It has no `Delete`, but it does have `Redact`, which redacts one memory version by its ID:

```go
// params is an anthropic.BetaBedrockMemoryStoreMemoryVersionRedactParams
version, err := client.Beta.Bedrock.MemoryStores.MemoryVersions.Redact(ctx, memoryVersionID, params)
```

The request is a POST to a path ending in `/redact`: `POST /v1/memory_stores/{memory_store_id}/memory_versions/{memory_version_id}/redact`. Sam gets back `(*anthropic.BetaManagedAgentsBedrockMemoryVersion, error)`, the same version type that `MemoryVersions.Get` returns.